**Q: I moved a policy rule out of a subagent's prompt and into a tool, and every eval task still passes. That proves the tool enforces it, doesn't it?**

A: It does not. Anthropic's single-agent-loop-kit says the eval cannot show this. A task may pass only because the model never tried the forbidden action, and such a pass says nothing about what the tool would have done had it been asked. The kit's advice is to prove a moved rule with a direct call. Call the tool yourself with a case that breaks the rule and check that it refuses. Then make that check a unit test. If the rule is a 30-day return window, for instance, call the tool with an order delivered 52 days ago and confirm no return is created.